**We deploy our Claude Platform MCP tunnel with Docker Compose, not Helm. Does the `setup` service log in to the Tunnels API some other way?**

It uses the same mechanism. The setup component, whether it runs as the Helm Job or as the Compose `setup` service, authenticates to the Tunnels API by exchanging an OIDC JWT through your federation rule. A failed exchange has the failure modes of any Workload Identity Federation exchange, so there are five things to examine: subject, audience, issuer, JWKS and lifetime. The Workload Identity Federation guidance on troubleshooting a failed exchange applies here as well. MCP tunnels on Claude Platform are in research preview.